A hobbyist mounted a camera sideways above her pottery wheel to stream demonstrations from a Linux box, and the picture needs turning. She would also like to receive her students' video.

Those are two different jobs in the Zoom Video SDK for Linux, as the Zoom plugin in Anthropic's knowledge-work-plugins repository lays them out. `IZoomVideoSDKVideoHelper` controls the local user's own camera with `startVideo()`, `stopVideo()`, `getCameraList()`, `selectCamera(deviceID)` and `rotateMyVideo()`, which takes 0, 90, 180 or 270.

```cpp
IZoomVideoSDKVideoHelper* video = video_sdk_obj->getVideoHelper();

IVideoSDKVector<IZoomVideoSDKCameraDevice*>* cameras = video->getCameraList();
video->selectCamera(deviceID);
video->startVideo();
video->rotateMyVideo(90);  // 0, 90, 180, 270
```

The students' video does not come through this helper. To receive another user's video, her app subscribes to that user's `GetVideoPipe()`, reached from the user's `IZoomVideoSDKUser` object.